**Q: I'm new to this plugin. What summary information sits at the top of a depo outline, before any questions start?**

The outline template in the `/deposition-prep` skill (litigation-legal plugin, Anthropic's claude-for-legal repository) begins with six fields. They are the deposition date, the witness's role (title and relationship to the case), the witness posture, the applicable deposition rules, a one-sentence goal explaining why the deposition is being taken, and a note on how the witness fits the case theory. Posture is one of adverse, friendly, neutral, or 30(b)(6) or state equivalent, the last being a corporate representative. That choice drives the form of the questions. Two of the fields look like this:

```markdown
**Why we're taking this depo:** [one sentence — the goal]
**Theory connection:** [how this witness fits the case theory]
```